A controller whose admin manages plugins may open Claude Cowork and find that the finance skills aren't available yet. The intercompany reconciliation can go ahead anyway, because a plain prompt describing the matching, the categories for differences and the journal entry output runs on its own. The step that gets skipped in that situation is adding the Finance plugin, which the reconciliation does not require.